**Q: My `BetaRunnableTool` is built. I figured it belongs inside the request parameters next to the model and messages. Right? (C#)**

Not for the tool runner. In the Claude C# SDK, `client.Beta.Messages.ToolRunner` takes two arguments: a `MessageCreateParams` holding `Model`, `MaxTokens` and `Messages`, and then the runnable tools as a separate list. The runner, a beta feature, handles the cycle of requests, tool calls and tool results. Awaiting `RunUntilDoneAsync()` drives that loop to its end.

```csharp
var client = new AnthropicClient();

var runner = client.Beta.Messages.ToolRunner(
    new MessageCreateParams
    {
        Model = Model.ClaudeOpus5_6,
        MaxTokens = 1024,
        Messages = [new BetaUserMessageParam { Content = "Is it raining in Lisbon?" }],
    },
    [getWeatherTool]
);

Console.WriteLine(await runner.RunUntilDoneAsync());
```

In this snippet, `getWeatherTool` is the `BetaRunnableTool` you defined, and the model is Claude Opus 5.6.